OpenTelemetry SDK tracing for Claude Platform has a setup that depends on the programming language. Each language comes with its install command, and a tracer provider has to be set up as well. Configuration happens in two places, SDK options and environment variables. The commands and settings are listed at `https://platform.claude.com/docs/en/manage-claude/opentelemetry/sdk.md`. The platform's other OpenTelemetry form, API tracing, is documented separately.